To file an answer on time, a housing clinic student needs his client's lease and the landlord's notice, and he wants the client to understand both what to send and why it's urgent. The document request template in the `client-letter` skill, part of the legal-clinic plugin in Anthropic's anthropics/claude-for-legal repository, covers this. It lists the documents needed, then says how to deliver them: drop off at the clinic, email, or bring to the next appointment. It gives a send-by date, and if there is a deadline it explains why:

```markdown
**Please send by:** [date — if there's a deadline, say why: "We need these
by [date] so we can file your answer before the court deadline."]
```

The letter ends by inviting the client to call the clinic if they lack some documents or aren't sure what is meant.